**Cloudflare Workers and Vercel Edge Runtime in the Anthropic SDK for TypeScript**

The Anthropic SDK for TypeScript counts Cloudflare Workers and the Vercel Edge Runtime among its supported runtimes. They stand alongside Node.js, Deno, Bun and Nitro, but unlike those four they are listed with no minimum version. TypeScript or JavaScript code deployed to either platform can use the `@anthropic-ai/sdk` package to send requests to the Claude API.